Watching channels for proposed next steps, following up once they come due, and sending meeting reminders are tasks an agent can handle autonomously for hiring and sales teams. Ando runs this work with scheduled deployments, the Claude Managed Agents feature that starts an agent session each time a cron schedule fires.